**Linked billing: managing the app**

With Linked billing, the Claude Platform OAuth feature, a developer has four kinds of steps available for an app. The developer can add test users, publish the app, change it, and delete it. Claude Platform OAuth is a Beta Service, meaning prerelease software provided under the developer's agreement with Anthropic. Its endpoints, parameters, and behavior can change during the beta, and it might not be suitable for production use.